The Onfire connector for Claude supports four kinds of sales work. Users can run AI prospecting that ranks buyers and champions, and they can enrich contacts with verified emails and phones. The connector also lets them build account research briefs and source accounts in their territory. Analyzing community sentiment and intent is the fourth. Onfire itself is an AI revenue-intelligence platform for technical-buyer go-to-market work.